**When an MCP tool has no small parts to report**

Twelve one-minute installations give a tool a natural moment to report after each one. A single 12-minute installation offers none, and Claude Code's default limit on silence over HTTP is five minutes. The tool can instead check for completion on a schedule and report the seconds elapsed. It also needs a maximum time to wait, or a job that never ends could hold Claude Code for hours. In the MCP Python SDK, with `ctx: Context` as a parameter:

```python
import asyncio

await start_install(version)
seconds = 0
while not await install_finished():
    await asyncio.sleep(30)
    seconds += 30
    await ctx.report_progress(seconds)
    # also stop here once a maximum wait time is reached
```

Each pass through the loop sends one progress update.